**Our cleanup job sometimes tries to remove Claude Managed Agents sessions that are mid-task. What guard should go in front of the call? We use Python.**

Fetch the session and inspect its status first. In Claude Managed Agents (beta), a session whose status is `running` can be neither archived nor deleted.

```python
retrieved = client.beta.sessions.retrieve(session.id)
print(f"Status: {retrieved.status}")
```

When `retrieved.status` is `running`, either skip that session or send a `user.interrupt` event by itself and wait until the session becomes `idle`. The check has a limit: a session can be `idle` while a workflow run is still open, and in that state archiving or deleting might return a 400 error. Have those runs end before you make the call.